**`parentSettingsBehavior: "merge"`**

`parentSettingsBehavior` is a key in Claude Code's `managed-settings.json`. In a Claude apps gateway deployment, where an organization's own gateway handles sign-in and inference routing, setting it to `"merge"` keeps one Claude Desktop behavior working: Claude Desktop delivers the egress allowlist to the Claude Code sessions embedded inside it. The key sits in the same file as the two login keys that route `/login` to the gateway.

```json
{
  "forceLoginMethod": "gateway",
  "forceLoginGatewayUrl": "https://claude-gateway.internal.example.com",
  "parentSettingsBehavior": "merge"
}
```